**Q: How would my team work out the right OpenShell rules for an agent, and how could we be sure what those rules really permit?**

A: Anthropic's September 28, 2026 post suggests a sequence for NVIDIA OpenShell, the open source runtime that blocks agent actions unless a rule allows them. A team can start with narrow permissions. It can then review the log, where OpenShell records every decision it allows or blocks, and use Claude to tighten the rules toward the least access a task needs. For the second part of your question, OpenShell has a policy prover. The prover uses mathematical proof to confirm what the agent can reach under the rules the team wrote.